Catalogs, magazines, brochures and reports can all take the form of digital flipbooks. Creating such flipbooks, publishing them and sharing them are the three jobs of the platform called Flipsnack. Its users can also reach the flipbook collections in their accounts from Claude, through the Flipsnack connector listed in the Claude marketplace; that route calls for admin access to a workspace on a paid plan.